**Q: What patterns does the Claude Security plugin's Early Reachability Audit look for when walking code that runs too early?**

A: Step 3 of the audit, stage 2 of the plugin's attack-surface-analysis skill, lists six patterns to check while tracing from entry points:

- dispatch tables that register handlers for all states and leave state checking to each handler
- cryptographic parsing of attacker-supplied certificate chains, tickets or signatures before any identity is established
- resumption and fast-path machinery that runs application-adjacent code before full authentication completes
- unauthenticated control or diagnostic messages multiplexed into an otherwise authenticated channel
- error paths that format, reflect or log attacker input pre-authentication
- session objects allocated and mutated for unauthenticated peers, which is state buildup before identity